An amateur astronomy app sends members a nightly observing guide in XML. Its developer used to force the layout by writing `<guide>` at the start of Claude's reply, a technique known as prefilling the `Assistant` turn. The app is now headed for a model where that is unavailable: prefilling is not supported on Claude 4.6 and later models or on Claude Mythos Preview.

Of the two replacements, structured outputs is an option only on models that support it, and it is meant for JSON that follows a schema. The other replacement, system prompt instructions, suits this XML guide. The developer states the format there:

```text
Structure every observing guide like this, and begin with the <guide> tag:

<guide>
    <target>
        <name>Object Name</name>
        <best_time>00:00</best_time>
    </target>
    ...
</guide>
```

The request then carries no prefilled `Assistant` text at all.